**Do the removal tests in a Claude API latency search get their own separate runs? And is that stage only about taking things away?**

No on both counts. A pass runs a set of configurations interleaved over the same eval tasks, baseline included, and the removal tests share their passes with the result being examined. Those passes test additions as well. Every change left out of the combinations (sets of changes switched on together), and every change that hasn't yet met the eval, such as one only timed on a single request, is turned on once. When an addition helps, it becomes part of the result. The check is then repeated on that updated result one time only.